**Owner, Primary Owner and Admin roles in Claude Team plan seat management**

On a Claude Team plan, Owners and Primary Owners are the only roles that can purchase seats, and only they can open Organization settings > Billing. Changing a member's seat type between Standard and Premium is open to more people: Admins and above can do it in Organization settings > Members. An Admin can therefore move members around within the seats the organization already owns but cannot buy more.